**Before anyone clicks Revoke on an exposed Claude Enterprise MCP tunnel token, is there triage to do?**

Yes, two checks, and their order matters.

1. Look at the tunnel's page in claude.ai. If it shows a **Beta** badge or a **Beta token**, or has no **Connect tokens** section, start at the response for a research preview tunnel.
2. Consider how far the exposure reaches. If both kinds of token (setup and connect) could be exposed, or anything else could be, such as stored keys, a host or an Owner's account, check when to respond to a compromise.

The ordinary leaked-token steps, which begin with revoking the token, cover only one kind of exposed token.